**I'm drafting Section 8.2 with the template from Anthropic's clinical-trial-protocol skill. Can I leave the visit timing out, since it's already in my schedule table?**

Yes. The template, part of the anthropics/healthcare repository, places the timing of procedures at each study visit in Section 1.3, Schedule of Activities (SoA), so those time points do not need to appear again in Section 8.2, Safety and Other Assessments. The discussion in 8.2 stays at a high level, and detailed information can go in a supporting document, the study's MOP or an SOP. Two things should still be written in 8.2: where approaches to decrease variability are used, such as centralized laboratory assessments, and, where appropriate, that qualified personnel will perform the procedures and evaluations.